**How to send a screenshot to Claude's Computer Use API and execute the returned click**

These steps follow Anthropic's May 13, 2026 guide "Best practices for computer and browser use with Claude", which covers the Claude 4.6 family (Opus 4.6, Sonnet 4.6, Haiku 4.5) and Claude Opus 4.7.

**1. Declare the size of the image you actually send.** `display_width_px` and `display_height_px` define the coordinate space in which the model returns clicks. They must equal the dimensions of the resized screenshot, not the native screen. The configuration below also enables zoom, which lets Claude 4.6 and 4.7 models inspect a screen region at higher resolution before clicking. Anthropic recommends it for dense UIs.

```python
{
    "type": "computer_20251124",
    "name": "computer",
    "display_width_px": 1280,
    "display_height_px": 720,
    "enable_zoom": True
}
```

**2. Put the instruction first.** With the text block ahead of the image block, the model knows what it is looking for as it processes the screenshot, which improves click accuracy.

```python
content = [
    {"type": "text", "text": "Click on the Submit button"},
    {"type": "image", "source": {"type": "base64", "media_type": "image/png", "data": screenshot_b64}},
]
```

**3. Convert the answer back to real screen pixels.** The screen measures `screen_w` x `screen_h`, and the resized screenshot measures `display_w` x `display_h`.

```python
scale_x = screen_w / display_w
scale_y = screen_h / display_h

screen_x = int(api_returned_x * scale_x)
screen_y = int(api_returned_y * scale_y)
```

Skipping this conversion, or declaring the wrong dimensions in step 1, offsets every click consistently.

**4. If clicks drift in one direction, recheck.** Anthropic lists three likely causes: mismatched display dimensions, image-first ordering, and a screenshot above the API's size limits that is being silently downscaled. Steps 1 and 2 address the first two. For the third, downscale beforehand to 1280x720, or use the "max API fit" approach, which computes the largest resolution within the limits that preserves the aspect ratio.